It is Monday, and a front-end developer who supports a marketing team has just connected his Asana account to the Asana plugin for Claude Code. He is looking at an empty prompt, unsure what to type to see his workload or add a new item.

Plain sentences are enough, because the plugin is used through natural language once the account is connected. Its marketplace listing suggests four prompts to try:

- "Find all my incomplete tasks due this week"
- "Create a new task in the Marketing project assigned to me"
- "List all sections in the Product Launch project"
- "Show me the status of the Q2 Planning project"

The first prompt fits his Monday review, and the second adds work under his own name. For the last two, he would swap in the names of his own team's projects.